Anthropic Human Review is switched off for a workspace that uses Enterprise Frontier Safeguards (EFS, beta) with customer-owned storage, which leaves Safety Case review to your own team. An Admin API attach request has to set `inference_data_privacy.human_review` to type `disabled`, and the change can need up to 2 hours. Verify it in the Claude Console: open the Workspaces page, open the workspace's side panel, and look for **My organization** under **Case review by**. Any other reading means you should contact your Anthropic account team and hold back real traffic until you have done so.